The Social Ads by OG plugin in the Claude marketplace includes six components, one for each ad platform it supports. They are `linkedin-ads`, `meta-ads`, `pinterest-ads`, `reddit-ads`, `snapchat-ads` and `tiktok-ads`. In the listing, every component is described as its platform's ads "with Opus Growth", for example "LinkedIn Ads with Opus Growth" and "TikTok Ads with Opus Growth".